Keisha maintains the runbook for a travel company's support bot. After the team enabled retention to use a Mythos-class Claude model, she started drafting a monthly reminder to have the stored prompts cleared.

The reminder duplicates what already happens. Anthropic's retention policy for covered models (Mythos-class models and future models of similar capability that Anthropic designates), effective June 9, 2026, keeps prompts and outputs for 30 days to support safety work, and after 30 days the data is deleted automatically. Her runbook should record two exceptions, which Anthropic describes as rare. Data is kept longer where Anthropic's automated trust and safety systems have flagged it, or where Anthropic is legally required to keep it. Outside those two cases, the deletion at 30 days takes place by itself.